**Per-message effort compared with the top-level setting**

Per-message effort and top-level effort behaved differently toward the prompt cache in Anthropic's October 20, 2026 test on the Claude Messages API. On a cached conversation of about 101,000 tokens, the per-message change read all 101,000 tokens and wrote none. The top-level change read only the 20,000-token system prompt and wrote the other 81,000 tokens. The result held on Claude Fable 5.1, Claude Opus 5.5, Claude Sonnet 5.5, and Claude Haiku 5.5, with the 5-minute cache.